**Q: In `usage.iterations`, how do I tell the model that declined from the one that answered?**

Check `type` and `model`. This example comes from server-side fallback, the Claude API beta that retries a refused request on another model, with `FALLBACK_MODEL_ID` standing for the model that answered:

```json
"iterations": [
  {
    "type": "message",
    "model": "claude-fable-5",
    "input_tokens": 535,
    "output_tokens": 0,
    "cache_read_input_tokens": 0,
    "cache_creation_input_tokens": 0
  },
  {
    "type": "fallback_message",
    "model": "FALLBACK_MODEL_ID",
    "input_tokens": 412,
    "output_tokens": 264,
    "cache_read_input_tokens": 0,
    "cache_creation_input_tokens": 0
  }
]
```

Here the declined first attempt on `claude-fable-5` has `"type": "message"`, and the answering fallback attempt has `"type": "fallback_message"`. Each entry keeps its own input count, 535 versus 412, and its own `cache_read_input_tokens` and `cache_creation_input_tokens`, so you can attribute usage per model.